**My browsing agent collects screenshots as tool results. Can Claude's API clear the old ones for me, or do I have to delete them myself?**

Let the API do it through context editing. It clears old tool results, including any images inside them, and on Claude models with preserved thinking it does so without making the thinking invalid. The request needs two things:

- `context_management`, with an edit of type `clear_tool_uses_20250919`
- the beta header `context-management-2025-06-27`

Deleting the screenshots yourself is the approach to avoid. When your own code clears, shortens, or re-encodes something it already sent, the thinking after that point becomes invalid, and the request can come back with a 400 error. Leave your stored `messages` as they were sent.